Amara, a data engineer in her first week at a new job, tries to start a Claude Code session on a repository stored on the company's own GitHub server. The session never begins, and she assumes the repository is misconfigured. The error reads:

```
Unable to get organization UUID
```

This message is about her credentials. It means Claude Code couldn't read a claude.ai organization from the credentials she is using. That matters here because her company's repositories live on GitHub Enterprise Server (GHES), a self-hosted GitHub instance, and Claude Code supports GHES only on Team and Enterprise plans. To get past the error, Amara should run `/login` in Claude Code and sign in with an account that belongs to her company's Team or Enterprise organization.